# Writing Error Messages for a Command-Line Tool That Calls Claude

Someone running a terminal tool needs to know what to do after a failed Claude API call. The Anthropic Python SDK raises a distinct exception class for each kind of failure, so each class can print its own instruction. A complete handler has seven clauses in the order below.

```python
import sys
import anthropic

client = anthropic.Anthropic()

try:
    response = client.messages.create(
        model="claude-opus-5-6",
        max_tokens=16000,
        messages=[{"role": "user", "content": sys.argv[1]}],
    )
except anthropic.BadRequestError as e:
    sys.exit(f"Request rejected: {e.message}")
except anthropic.AuthenticationError:
    sys.exit("The API key is invalid.")
except anthropic.PermissionDeniedError:
    sys.exit("This key lacks the required permissions.")
except anthropic.NotFoundError:
    sys.exit("Unknown model or endpoint.")
except anthropic.RateLimitError as e:
    wait = int(e.response.headers.get("retry-after", "60"))
    sys.exit(f"Rate limited. Run again in {wait}s.")
except anthropic.APIStatusError as e:
    if e.status_code >= 500:
        sys.exit(f"Server error {e.status_code}. Try later.")
    sys.exit(f"API error: {e.message}")
except anthropic.APIConnectionError:
    sys.exit("Network error. Check your internet connection.")
```

The first four messages tell the user what to correct: the request body, the key, the key's permissions, or the model or endpoint name. For a bad request, `e.message` supplies the detail.

Two branches tell the user to wait. A rate limit reports its delay in seconds through the `retry-after` header, and the code assumes 60 seconds when that header is absent. A status of 500 or above is a server error worth retrying later.

The final clause has no status to print. `anthropic.APIConnectionError` signals a network failure and is separate from `anthropic.APIStatusError`, the class that provides `e.status_code` and `e.message`.